**Q: If Claude spots a mistake through the Dext connector, I assume it can post the correcting journal and file the return for me?**

No. According to its Claude marketplace listing, every tool in the Dext connector for Claude is read-only. The connector reads from Dext and from the firm's connected accounting software. It does not create, edit or delete records, it does not post journals, and it does not file returns. Claude can use it to look at journals, review a VAT return summary or surface data health insights by severity, but a correction or a filing has to happen outside the connector.